During a review of an old commission calculator, sales operations manager Jonas marked one rule as wrong and flagged another for discussion. He is afraid the rebuild will copy the bad behavior anyway, or push ahead before the discussion happens.

The code-modernization plugin for Claude Code treats business rules marked wrong or needing discussion in `modernize-review` as not settled, and later commands respect that. The `brief` command lists them as open questions and never builds a Behavior Contract on them. The `transform` and `reimagine` commands will not pin a wrong rule as the oracle, the reference for what counts as correct behavior. They also stop on a rule of priority P0 that is still under discussion. If the rule Jonas flagged is P0, those two commands stop on it while it stays under discussion.